**Two quick ones on the SuperBooks connector for Claude: is there a rate limit, and how do I cut off access?**

Yes, there is a limit: SuperBooks rate-limits connector credentials to 120 calls a minute. To cut off access, revoke the credential from Settings > Developer, which the SuperBooks listing in the Claude marketplace says can be done instantly. Both measures are among the safety features that SuperBooks describes for its connector, which lets Claude work on bookkeeping in your own SuperBooks account over an OAuth connection.